**Your metadata's issuer URL comes back unchanged**

The way you write your authorization server's issuer URL in its metadata is the way it returns to you. Claude Managed Agents workload authorization grants (beta JWTs that identify an agent and its organization) repeat that URL exactly, as the sole member of an array such as `["https://auth.example.com"]`. It differs from the customer issuer, the Anthropic URL found in `iss`. No other claim draws on your metadata, and the one that does is named `aud`.